**Keeping a dead control channel from passing as live**

So that a dead channel never passes for a live one, an unreadable control descriptor stops the run before it begins: the command is not started and an error is returned. Failure later on depends on timing. With no update yet delivered, the channel's death ends the command as well; after at least one update, the failure is reported and the last applied config stays in effect for the running command. These rules belong to `--control-fd` in the Anthropic Sandbox Runtime (`srt`), which accepts only integers of 3 or above because 0–2 are the standard streams.